**New to plugins here. Say I've built a web page while chatting and want to send a friend a link. Which part of Build Once AI Pages deals with that, and when does it apply?**

The part you want is `publish-and-host`, the skill included in the Build Once AI Pages plugin from the Claude marketplace. By its own description, the skill publishes and hosts a web page made in the conversation. The page goes online at its own Build Once address in one step, ready to share with a link, which is what you would send your friend. As for when it applies, the description says to use the skill when someone asks to publish, so a request to publish the page you just made is the situation it is written for.